**A config template for Claude apps gateway with Bedrock and Okta**

Anyone configuring Claude apps gateway for AWS, with a Bedrock upstream and Okta acting as identity provider (IdP), has a template to begin from. It is shaped for AWS and ships alongside the other reference deployment files, all of which users are told to adapt to their own environment. The template's name is `gateway.yaml.example`, and it sits in `examples/gateway/aws` within the anthropics/claude-code repository on GitHub.